Section 8.4.2 of the NIH/FDA protocol template in Anthropic's clinical-trial-protocol skill offers an example timeline for prompt reporting of unanticipated problems (UPs). It has one entry for UPs that are serious adverse events (SAEs) and another for any other UP. In both, the report goes to the Institutional Review Board (IRB) and to the Data Coordinating Center (DCC)/study sponsor, and the period runs from the investigator becoming aware. Neither entry gives a number of days: each holds the placeholder `<insert timeline in accordance with policy>`.